An open-source maintainer, Hana, tidied up her projects over the weekend and deleted several old branches. On Monday, the automated job that reviews two of her repositories hadn't started.

That job is a Claude Code cloud scheduled task, a saved configuration that runs automatically in the cloud (research preview). The warning under **History** reads: "The last run didn't start because its repository or branch wasn't available."

Hana has three things to check:

* On GitHub, each repository in the task must have the branch the run starts from. With two repositories, she checks both.
* Her GitHub access must cover each repository in the task.
* If her GitHub connection expired, she reconnects GitHub.

The weekend cleanup makes a missing branch the first suspect, but lost access or an expired connection is worth ruling out too. The warning clears when a later run starts.